An engineer at a payroll-helpdesk company moves to a different internal group, and an admin tidies up by taking him off several member lists in the Claude Console. His coding assistant stops authenticating the same afternoon, yet the ticket-tagging service that runs on a credential he once created keeps answering.

The two credentials are different kinds of key on Claude Platform. Claude Code mints a per-user API key in the Claude Code workspace when a member signs in with a Claude Console account. That key stops working if its owner is removed from the Claude Code workspace or from the organization. Either removal is enough.

The ticket-tagging service uses a workspace key, which does not stop working when its owner is removed. An admin who removes a person should therefore expect the Claude Code key to die and should review any workspace keys separately.